A tunnel that your install pointed at by mistake may have working installs of its own, and revoking a certificate authority (CA) they depend on would fail their requests immediately. When you finish a Claude Enterprise MCP tunnel domain or ID fix (release 3.0.0 or later on research preview), leave in place any CA or token those installs continue to use. In this cleanup, the single place where a CA may be revoked is the wrong tunnel.